# True or false: five claims about customer-held buckets in Enterprise Frontier Safeguards

Each claim concerns a company on Claude Platform whose customer keeps Enterprise Frontier Safeguards (EFS) data, such as Transcripts and Safety Cases, in the customer's own Amazon S3 or Google Cloud Storage bucket. The *linked workspace* is the workspace tied to that customer's user profile.

**1. The customer can read the company's system prompt in their Transcripts.**
False. On Claude Platform, those Transcripts exclude the system prompt. Tool definitions, MCP server definitions, and output schemas are excluded too.

**2. Anthropic contacts the customer when a Safety Case appears.**
False. No notice comes from Anthropic. Alerts for new files are the customer's to configure.

**3. The company can submit the Safety Case response to save the customer time.**
False. The company can't respond for the customer, who replies with a response file. With Google Cloud Storage, the file belongs in the customer's own folders.

**4. Test requests should precede real traffic.**
True. The company sends them through the linked workspace with the customer's user profile ID, to confirm that the bucket attach took effect and that objects arrive. The customer does the checking by looking for new objects in their bucket, and on Google Cloud Storage in their own folders.

**5. An empty bucket just after the test proves that the attach failed.**
False. New objects can take a while to appear with either storage provider. The company should warn the customer about the lag so that they allow for it when they check.